**Generated code still needs manual linking**

Picture an application on Amazon Bedrock whose requests now carry a user profile ID in the right place, yet whose AWS account was never linked to the organization that creates the user profiles. That gap can remain after Claude Code has written the integration, because linking accounts, projects and organizations is something it leaves to you. The part Claude Code does handle, adding user profiles to your code and positioning each ID correctly for the cloud platform, comes from this subcommand:

```
/claude-api user-profiles
```